Giving each agent session its own container inside your AWS account is one of two ways to run built-in tools with the Claude Managed Agents beta on Amazon Bedrock. The alternative places the sandbox on your own machine. You decide between them session by session. The AWS service behind the in-account option, which executes the agent toolset and supplies the per-session containers, is Amazon Bedrock AgentCore Runtime.